# Single sign-on profiles in Claude Desktop SSH sessions

A single sign-on AWS profile for Claude Desktop SSH remote sessions on Amazon Bedrock should stay in `~/.aws`, on the host and on the device. The reason is that `aws sso login` saves its token in `~/.aws/sso/cache` whichever folder holds the profile. If the profile is in another folder, such as one named by `inferenceBedrockAwsDir`, the Claude Code engine doesn't sign in on a host that reaches AWS only through a proxy.